**How to prepare integration tests for a backend service in a Managed Agents cloud sandbox**

Suppose a Java API with a Rust worker is tested against PostgreSQL and Redis, and an agent on Claude Managed Agents (beta) should run the suite. These steps apply to `cloud` environments, where Anthropic supplies the container.

**1. Match the build to the installed compilers.** Java is OpenJDK 21, with both Maven and Gradle. Rust is the stable toolchain from rustup, with Cargo. Services in other compiled languages are covered too: Go 1.27 uses Go modules, and C/C++ code has GCC 13 and Clang with make, CMake and Ninja.

**2. Avoid building the plan around containers.** `docker` is listed among the development tools, but its availability is limited. The locally installed database servers are the more direct route for this suite.

**3. Tell the agent to start the databases.** PostgreSQL 16 and Redis 7 are installed as servers with their clients, `psql` and `redis-cli`. Neither server runs by default, so startup has to come before the first test. For a test that needs only an embedded store, SQLite is reachable through language bindings such as Python's `sqlite3` module.

**4. Decide on network access.** The mode is set on the environment and is either `unrestricted` or `limited`. Check what the chosen mode allows before relying on dependency downloads.

**5. Use the command-line tools already present.** `git` manages the checkout and `tmux` keeps a server in its own terminal. `curl` or `wget` probes endpoints, while `jq` and `yq` read JSON and YAML. For logs and edits there are `rg`, `grep`, `sed`, `awk`, `diff`, `patch`, `vim` and `nano`. `tar`, `zip` and `unzip` handle archives, and `make` and `cmake` drive builds.